# How to Fetch Work Queue Statistics from the Claude API with curl

These steps call Get Queue Statistics, a beta endpoint of the Claude API that reports on the work queue of an environment.

**1. Collect the two values.** Set `ENVIRONMENT_ID` to the ID of the environment and `ANTHROPIC_API_KEY` to your API key. The environment ID fills `environment_id`, a string that is the endpoint's only path parameter.

**2. Choose the headers.** The endpoint accepts three optional headers: `anthropic-version` (a string), `anthropic-beta` (an array) and `anthropic-workspace-id` (a string). Anthropic's example for the Claude API sends the first two, with the beta value `managed-agents-2026-04-01`, and passes the key as a bearer token.

**3. Send the GET request** to `/v1/environments/{environment_id}/work/stats`:

```bash
curl https://api.anthropic.com/v1/environments/$ENVIRONMENT_ID/work/stats \
    -H 'anthropic-version: 2026-10-21' \
    -H 'anthropic-beta: managed-agents-2026-04-01' \
    -H "Authorization: Bearer $ANTHROPIC_API_KEY"
```

**4. Check the shape of the reply.** An HTTP 200 response holds a `BetaSelfHostedWorkQueueStats` object. The sample below uses a placeholder string where a real timestamp would appear:

```json
{
  "depth": 0,
  "oldest_queued_at": "oldest_queued_at",
  "pending": 0,
  "type": "work_queue_stats",
  "workers_polling": 0
}
```

Expect five fields: `type`, whose value is `"work_queue_stats"`, and the statistics `depth`, `oldest_queued_at`, `pending` and `workers_polling`. Two of them may be null, namely `oldest_queued_at` (a string or null) and `workers_polling` (a number or null). The fields `depth` and `pending` are numbers.